A chat can be listed with no creator details when two conditions hold together: the API key in use is restricted to a single organization, and the person who started the chat has stopped being a member of that organization. In other cases the creator's `id` and `email_address` are present. This information lives in the `user` field, an object or null, of the Claude Compliance API response from `GET /v1/compliance/apps/chats`.